**How to fire a Claude Code routine from GitHub Actions and surface the session link**

This procedure starts a Claude Code routine (a saved prompt, repositories, and connectors) when CI fails and prints a link to the run. The fire endpoint is experimental and needs a claude.ai account on a Pro, Max, Ultra, Team, or Enterprise plan with Claude Code on the web enabled.

1. Add an API trigger to the routine at claude.ai/code/routines, and store the URL and token as secrets. The token works for that routine alone. Should it be compromised, it can trigger the routine but cannot read anything, touch other routines, or reach account data.

2. Add the step:

```yaml
- if: failure()
  env:
    ROUTINE_FIRE_URL: ${{ secrets.ROUTINE_FIRE_URL }}
    ROUTINE_FIRE_TOKEN: ${{ secrets.ROUTINE_FIRE_TOKEN }}
  run: |
    curl -s -X POST "$ROUTINE_FIRE_URL" \
      -H "Authorization: Bearer $ROUTINE_FIRE_TOKEN" \
      -H "anthropic-version: 2026-10-21" \
      -H "Content-Type: application/json" \
      -d "{\"text\": \"CI failed: run $GITHUB_RUN_ID\"}" > fire.json
    jq -r '.claude_code_session_url' fire.json
```

3. Read the result. On `200 OK`, `fire.json` holds three strings: `type`, which is always `routine_fire`; `claude_code_session_id`, the ID of the session created for this run, such as `session_01HJKLMNOPQRSTUVWXYZ`; and `claude_code_session_url`.

4. Open the printed link, for example `https://claude.ai/code/session_01HJKLMNOPQRSTUVWXYZ`, in a browser. The request does not wait for the session to finish, so this page on claude.ai is where you watch the run, review its changes, or continue the conversation.

Each failing build starts a session that counts against Claude Code subscription usage, just as an interactive session does, rather than Claude Platform usage.